Before writing house style rules for the Claude-generated dashboards of a warehouse logistics product, an engineer wants to see how Anthropic itself instructs Claude on interface design. So far she has only fragments that colleagues pasted into a chat thread, with no record of where they came from.

Anthropic publishes a full frontend-design skill definition on GitHub. The repository is `anthropics/claude-code`, and the file's path is:

```text
plugins/frontend-design/skills/frontend-design/SKILL.md
```

The direct link is https://github.com/anthropics/claude-code/blob/main/plugins/frontend-design/skills/frontend-design/SKILL.md.

The file accompanies Anthropic's sample system prompt snippet in `<frontend_aesthetics>` tags, which guides Claude on typography, color and theme, motion, and backgrounds so that models such as Claude Opus 4.5 and Claude Opus 4.6 don't default to generic patterns. For a detailed guide to the topic, she can also read the blog post at https://www.claude.com/blog/improving-frontend-design-through-skills.